Route planners at a recycling collection company spent weeks refining how Claude responds in their Slack channel. Engineering now wants Terraform to take over without wiping that work.

Importing fits, because it brings an already set-up Claude Tag channel under Terraform and keeps its stored settings. Find the channel's `slch_` ID, which is Claude Tag's identifier and differs from Slack's own ID. Then, instead of writing a resource block, add an `import` block:

```hcl
import {
  to = anthropic_beta_claude_tag_slack_channel.routes
  id = "slch_011CZkZmRt4vNq8sHbYw2KdX"
}
```

Run `terraform plan -generate-config-out=channel.tf`, review the generated settings, and apply.

A workspace is imported the same way, using an `anthropic_beta_claude_tag_slack_workspace` address and the `slws_` ID that List Slack Workspaces returns. These resources belong to Anthropic's Terraform provider and call the Claude Tag API, which is in beta for Claude Enterprise organizations only.